Daniel has two instructions for Claude Code. One says that all TypeScript must use strict mode, no matter what the task is. The other is a long checklist that only matters when someone asks for a code review. He is tempted to put both in the same place.

Claude Code offers a different home for each. `CLAUDE.md` files load into every conversation, so an instruction that must always apply belongs there, and the strict mode rule is exactly that kind. Skills, which are task instructions kept in a `SKILL.md` file with a name and description, load on demand when they match the request. Daniel writes the strict mode rule in `CLAUDE.md` and turns the checklist into a skill. The first is present in each conversation, and the second appears when a review is requested.